The CONTRIBUTING.md of the Claude Cookbooks begins its quick start with installing uv, the recommended package manager, through its install script or through Homebrew. The contributor then clones the repository and sets up the development environment. Running `uv sync --all-extras` creates a virtual environment and installs dependencies, and pip is offered as an alternative.

```bash
curl -LsSf https://astral.sh/uv/install.sh | sh
# Or with Homebrew:
brew install uv

git clone https://github.com/anthropics/claude-cookbooks.git
cd claude-cookbooks

uv sync --all-extras
# Or with pip:
pip install -e ".[dev]"
```